`BetaManagedAgentsBedrockSessionResourceParams` is the type in the Claude Managed Agents beta API for Amazon Bedrock that describes a resource for a session's sandbox. It is a union, so each value takes one of four forms:

```
BetaManagedAgentsBedrockSessionResourceParams =
  BetaManagedAgentsMemoryStoreResourceParam
  or BetaManagedAgentsS3MountResourceParams
  or BetaManagedAgentsS3ObjectResourceParams
  or BetaManagedAgentsSandboxPathResourceParams
```

Three of the four member names end in the plural `Params`. The memory store member alone ends in the singular `Param`.